An internal helper package at a furniture marketplace adds tracing around each product-description request sent to Claude. During the move to the `anthropic` Python SDK 1.x, a developer switched the client passed to `Anthropic(...)` over to `httpx2`, the SDK's new HTTP library, and left the helper package alone.

The job is half done. A project's own HTTP middleware must be re-based onto `httpx2` too, not just the outermost object. That covers a subclass such as `class TracingTransport(httpx.BaseTransport)`, the inner `httpx.HTTPTransport()` that a wrapper delegates to, any `httpx.Auth` flow, and the annotations on `event_hooks` callables.

```python
import httpx2

class TracingTransport(httpx2.BaseTransport):
    def __init__(self):
        self._inner = httpx2.HTTPTransport()
    # request-handling method omitted
```

The inner transport is easy to miss. A wrapper left delegating to an old-`httpx` transport hands the SDK `httpx.Response` objects instead of `httpx2` ones.